Two cousins run separate shops, one selling pet supplies on a Canva Pro plan and one selling furniture on Canva Enterprise. They compare notes and find that only the pet shop owner had to make edits in Canva by hand.

The canva-creator skill in Anthropic's small-business plugin generates design candidates differently by plan. On Enterprise, Claude sends one `POST /v1/autofills` request per candidate, with the template ID and the field values, and polls all the jobs concurrently. Autofill means Canva fills the brand template's fields itself.

Pro and Teams plans have no autofill API. There Claude calls `POST /v1/designs` to create copies, describes the text and image edits for the owner to apply in Canva, and collects the design IDs back. Either way, a row's candidates are fired simultaneously.